**`office_agent.doc_*` document-edit funnel events**

The `office_agent.doc_*` events track the edit lifecycle in Office agents telemetry for Word, where `agent.surface` is `doc`. There are four:

- `office_agent.doc_edit_received_total`
- `office_agent.doc_edit_parsed_total`
- `office_agent.doc_edit_applied_total`
- `office_agent.doc_proposed_edit_reviewed_total`

PowerPoint and Outlook add no surface-specific attributes or events beyond the common schema. The events appear in traces sent to a custom OpenTelemetry collector, which is available to Claude Enterprise organizations and to deployments on Amazon Bedrock, Google Vertex AI or a gateway.